**Reusing our shared `httpx.Client` factory for Claude calls**

*Every service here builds HTTP clients from one helper that returns `httpx.Client`. Can I hand that to the Anthropic Python SDK as `http_client`?*

No, that raises a `TypeError`. The SDK sends requests with `httpx2`, an API-compatible fork of `httpx`, and `http_client` must be an `httpx2` client. Clients from the separate `httpx` package are rejected.

Don't simply swap the helper to raw `httpx2.Client` or `httpx2.AsyncClient` either. Use `DefaultHttpxClient` for sync code and `DefaultAsyncHttpxClient` for async code, because they preserve the SDK's default configuration, such as timeouts and connection limits:

```python
from anthropic import Anthropic, DefaultHttpxClient

client = Anthropic(
    http_client=DefaultHttpxClient(
        proxy="http://my.test.proxy.example.com",
    ),
)
```

Customizations such as proxies and transports go on that client object.